**Q: Since Helena by Enrich Labs posts to Instagram and TikTok, I assume it'll generate the images and video clips for me too?**

That assumption is mistaken. The Claude marketplace listing for Helena by Enrich Labs says: "The connector does not provide AI image, video, or audio generation." All three media types are excluded. Helena, the autonomous AI marketing agent that the plugin connects to Claude, does draft, schedule and publish posts for Instagram, TikTok, LinkedIn, X and Facebook, and it drafts or publishes blog posts and landing pages. AI generation of pictures, video or sound is outside what the connector offers.